Four of the seven Legacy Reports endpoints in Zoom Contact Center are mapped to the same permission string in the granular OAuth scopes reference of the partner-built Zoom plugin for Claude. They return agent leg reports, agent time sheet reports, historical reports on a queue's agents, and historical agent reports by queue. The scope listed for every one of them is:

```
contact_center:read:agent_report:admin
```